**Q: If I put the staging files and batches in their own workspace on Claude Models on Google Cloud (Anthropic managed), that keeps the interns out of production, doesn't it?**

It separates the resources, but it doesn't restrict the people. Every workspace has its own ID, and workspace resources belong to whichever workspace ID was set for the request. That covers files, skills, batches, Claude Managed Agents sessions, and other workspace resources, so your staging files and batches would sit in the staging workspace. Access works at a different level. IAM roles such as `roles/claude.user` are granted on the Google Cloud project, and a role applies to every workspace in that project. An intern with that role reaches the production workspace as well. Separate access takes separate Google Cloud projects.